**Pull request: tag sessions at runtime and log a usable trace URL (TypeScript, Managed Agents)**

*What changes.* After creating a Claude Managed Agents session, the service now logs a Console link built from configuration.

```ts
const session = await client.beta.sessions.create({
  agent: agent.id,
  environment_id: environmentId,
  title: "Nightly refactor",
});
console.log(
  `https://platform.claude.com/workspaces/${workspaceId}/agents/sessions/${session.id}`,
);
```

*Why `workspaceId` is a new setting.* I looked for the workspace on the returned object and it is not there. The session object has `type` (always `"session"`), `id`, `title`, the ISO 8601 timestamps `created_at`, `updated_at` and nullable `archived_at`, plus `environment_id`, the `agent` configuration, a `resources` array (files, repos, memory stores) and timing `stats`, among other fields, but no workspace. Our key is outside the organization's Default workspace, the only case where the literal `default` works. I copied our workspace ID from the Console URL bar and stored it beside the API key.

*Tagging.* The follow-up job updates each session's `title` and `metadata`. Metadata is our own key-value pairs, limited to 8 keys, and we use five.

*Dropped from the original plan.* I wanted to attach vaults (MCP credential references) in that same update. `vault_ids` is create-only, and an update request that sets it is rejected, so vaults have to be passed when the session is created. Changing tools later is allowed: an update can override the session-local `agent.tools` and `agent.mcp_servers`.

*Testing.* I opened the logged link for three new sessions, and each loaded its trace.